Following a Claude Code update, Sana's project script that produces headers for an MCP (Model Context Protocol) server can no longer see a credential she exported in her shell.

This matches a change in Claude Code 2.1.238 (August 20, 2026). An MCP `headersHelper` that comes from a project `.mcp.json`, a plugin or an agent file began running without inherited credential environment variables. Sana's helper is declared in the project's `.mcp.json`, so it cannot depend on credential variables passed down from her environment and must get its credential another way.

The release also changed where other helpers run. Those at user, managed and claude.ai scope started running from the Claude config directory, so anyone who wrote such a helper with relative paths should expect them to start from there.